Claude Haiku 5.5's newer tokenizer, the mechanism that converts text into tokens, has no bearing on the shape of Claude API requests and responses. What it does affect is every quantity expressed in tokens: measured prompt lengths, token budgets and estimates carried over from Claude Haiku 4.5 all shift. Other Claude Haiku 5.5 changes can still require code edits, such as assistant message prefill returning an error, but those are separate from the tokenizer.